"SSO before RBAC" is the ordering rule for identity and access in a Claude Cowork deployment on Claude Enterprise. Single sign-on (SSO) is set up first, and role-based access controls (RBAC) follow. Connectors, which link Cowork to tools such as Slack, Google Workspace and M365, are configured once RBAC is in place. The rule comes with a warning: an admin should hold off on enforcing SSO, and on migrating users to custom roles, until SSO and RBAC are both fully configured.